**Message: "plugin is locked by managed settings" in Claude Code**

```
--plugin-dir copy of "<name>" ignored: plugin is locked by managed settings
```

Claude Code shows this message in a terminal session when it declines to load a plugin passed with `--plugin-dir`. The manifest name of that copy equals the name part of a plugin id that managed settings list. The listed value makes no difference: an entry of `false` blocks the copy just as `true` does. The setting that holds the id is `enabledPlugins` in managed settings.